A construction scheduling agent already reuses its own prompt cheaply from request to request, so the developer expected the stronger model it consults to benefit too. The usage records show that model reading nothing from cache.

Prompt caching for the advisor tool (beta, header `advisor-tool-2026-03-01`) has two layers, and one does not switch on the other. Executor-side caching covers the model doing the task: the `advisor_tool_result` block caches like any other content block, so a `cache_control` breakpoint placed after it in a later request hits. Advisor-side caching covers the consulted model's transcript and is enabled on the tool definition, shown in Python:

```python
tools = [
    {
        "type": "advisor_20260301",
        "name": "advisor",
        "model": "claude-opus-5-6",
        "caching": {"type": "ephemeral", "ttl": "5m"},
    }
]
```

That second layer breaks even at roughly three advisor calls in a conversation.